Per-session sandboxes, persistent agent configs, and tool execution hosted by Anthropic describe a server-managed, stateful agent. Before committing to that design, check the deployment platform, because only some platforms offer it; on the others, build with the Messages API and tool use instead. The `claude-api` Agent Skill records these constraints. The Anthropic-hosted surface providing such agents is in beta and is called Claude Managed Agents.